Semiconductor engineers working in design, verification or physical implementation are the audience for one of Anthropic's on-demand webinars, as are semiconductor leadership and those driving AI innovation across an organization. Anthropic says that it built the session specifically for these groups. It takes the form of an ask-me-anything (AMA) session with the company's Applied AI team, and it is called "Claude Code for Semiconductor Teams."